**Q: All I have is a channel ID copied from Slack, starting with `C`. Can I use it in a Claude Tag API query string, or do I need the API's ID first?**

Use it as is. In query parameters, the Claude Tag API (beta, Claude Enterprise only) expects Slack's own IDs. `slack_channel_id` takes a Slack channel ID beginning with `C` or `G`. `slack_workspace_id` takes Slack's workspace ID, which Slack's API calls the team ID; it begins with `T`, or with `E` for an Enterprise Grid.

The IDs that the Claude Tag API issues itself, `slch_` for channels and `slws_` for workspaces, don't belong in these parameters. They start with the wrong letter, so the request returns `400`. Those IDs go in request bodies and appear in responses instead.